**How to install community plugins for Claude Code and Claude Cowork, and what the deprecation changes**

The README of the GitHub repository anthropics/claude-plugins-community gives separate installation instructions for the two products that its community-contributed plugins serve. Read its warning before following them: the repository is deprecated, and it will be archived and then deleted.

**In Claude Code**

The README lists two commands. The first adds the repository as a marketplace, which is a list of plugins available to install. The second installs one plugin from that marketplace.

```bash
claude plugin marketplace add anthropics/claude-plugins-community
claude plugin install <plugin-name>@claude-community
```

Replace `<plugin-name>` with the name of the plugin you want. The two commands use different identifiers: the first takes the repository path `anthropics/claude-plugins-community`, while the second uses the suffix `@claude-community`. Because the repository is deprecated, a plugin installed from this marketplace may stop loading.

**In Claude Cowork**

No command is given for Cowork. Under the heading "Using this marketplace", the README says to install plugins from claude.com/plugins.

**If you already installed plugins from this marketplace**

1. Go to claude.ai/plugins, the address that the deprecation warning names as the place to find plugins instead.
2. Install your plugins again from there, since the ones that came from the community marketplace may stop loading.

Two similar addresses appear in the README. The deprecation warning points to claude.ai/plugins, and the Cowork instruction points to claude.com/plugins.